The Founder stage at Code with Claude London: Extended (20 May 2026) featured founders and technical leaders from startups built on Claude. They walked through the bets they made, the road from prototype to first revenue, and their judgement calls. Anthropic framed the stage on its view that when anyone can build, the founder's edge is knowing what to build and sticking with it.